The setup README for a fitness-coaching app's code reviewer has a numbered list: upload the skill first, note the returned identifier, and only then create the agent. Contributors often get the order wrong.

Files managed by `ant apply` (`ant` CLI 1.30.0 or later) make that list unnecessary, because resources refer to each other by path. Wherever the Claude API expects another resource's ID, the file gives the relative path to that resource's file instead. In `agents/reviewer.md`:

```markdown
---
name: Code reviewer
model: claude-opus-5-6
skills:
  - ../skills/pr-summary
---

You review pull requests for correctness, security, and readability.
```

The entry under `skills` points to the skill directory `skills/pr-summary`. Running `ant apply .` creates the resources in dependency order, so the skill comes before the agent, and it fills in the real IDs. A deployment names its agent, environment, and memory store by path in the same way.